A principal investigator has a free afternoon and wonders what will happen, and in what order, when Claude finishes the operational and statistical part of his study protocol.

Step 4 of the clinical-trial-protocol skill in Anthropic's life-sciences repository sets out this sequence:

1. Verify that Step 3 is complete.
2. Perform the sample size calculation, which involves asking the user for parameters and running the calculator script.
3. Read the protocol template, taken from metadata, and the shared guidance.
4. Synthesize operational and statistical content for Sections 8-11.
5. Write Sections 8-11 to a new file.
6. Concatenate all protocol sections.
7. Update the protocol and intervention metadata.

His input is needed early. The questions about statistical parameters come in the second item, before the content for Sections 8-11 is put together.